`client.beta.messages.tool_runner()` creates the beta tool runner in the Anthropic Python SDK, which runs tools when Claude calls them. The call takes `model`, `max_tokens`, `tools`, and `messages`. Functions decorated with `@beta_tool`, here `get_weather` and `calculate_sum`, go straight into the `tools` list. Iterating over the returned runner gives each message.

```python
runner = client.beta.messages.tool_runner(
    model="claude-opus-5-6",
    max_tokens=1024,
    tools=[get_weather, calculate_sum],
    messages=[
        {
            "role": "user",
            "content": "What's the weather like in Paris? Also, what's 15 + 27?",
        }
    ],
)
for message in runner:
    print(message)
```